`mcp-error-and-rate-limit-triage`, a skill in Automations.app's Claude marketplace plugin MCP Connections - Automations.app, diagnoses failed MCP connections and approved reads. The diagnosis works from sanitized HTTP/JSON-RPC evidence. It also draws on the protocol version, scopes, timeout, quota and bounded retry design, meaning a retry design that has limits.